File names and file text blur together when several documents are dropped into one long prompt as plain text. XML labels keep them distinct for current Claude models (including Claude 4.6 and later models and Claude Haiku 4.5). Each file gets a `<document>` wrapper. Its name, such as `competitor_analysis_q2.xlsx`, goes in `<source>`, its body goes in `<document_content>`, and other metadata gets subtags of its own. The double-brace placeholder below stands for the spreadsheet's contents:

```xml
<document index="2">
  <source>competitor_analysis_q2.xlsx</source>
  <document_content>
    {{COMPETITOR_ANALYSIS}}
  </document_content>
</document>
```